To attach a workspace to a federation rule from Rust, a program posts to `/v1/organizations/federation_rules/{federation_rule_id}/workspaces` and receives a `BetaFederationRuleWorkspace`. A GET on that path returns `Page<BetaFederationRuleWorkspace>`, and detaching a workspace uses `DELETE /v1/organizations/federation_rules/{federation_rule_id}/workspaces/{workspace_id}`, which returns `WorkspaceRemoveResponse`. The Anthropic Rust SDK wraps these requests as `add(WorkspaceAddParams)`, `list(WorkspaceListParams)` and `remove(WorkspaceRemoveParams)` on the beta resource `client.beta().organization().federation().rules().workspaces()`.

```rust
// params is a WorkspaceAddParams
client.beta().organization().federation().rules().workspaces().add(params).await
```